Artboards in Claude Design are the frames on the canvas that each hold one screen, and they are useful for design reviews. Asking Claude to put each alternative approach on its own artboard lets the designer and the reviewers compare the options side by side. A sample prompt: "Create two versions of this checkout flow on separate artboards, one single-page and one multi-step, so I can compare them in a design review."